**`PreModelSwitch` and `PostModelSwitch`**

`PreModelSwitch` is the Claude Code hook event that fires before Claude Code applies a model switch that you or a client requested, and it can block the switch. `PostModelSwitch` fires after the session's model changes. Its coverage includes changes that Claude Code makes on its own, such as restoring the model when you resume a session.